Lever-specific stopping signals keep an eval-driven Claude cost-reduction search bounded, and no two levers share one. Prompt rounds end when two consecutive variants fail to beat the incumbent (the current best) beyond the eval's noise band, or at the cap of about 3-4 rounds per model. Effort cuts stop inside the noise band. The model×effort walk, which probes pairings of model and effort level called cells, ends when no unprobed cell projects cheaper than the incumbent and the extension trigger is quiet.